**Redaction of `plugin.name`, `marketplace.name` and `plugin.version` on `claude_code.plugin_loaded`**

Claude Code's `claude_code.plugin_loaded` OpenTelemetry event, logged per enabled plugin at session start, reports the plugin in `plugin.name` and, when known, its marketplace in `marketplace.name`. For a plugin outside the official marketplace and the built-in bundle, both values are replaced by the string `"third-party"` unless `OTEL_LOG_TOOL_DETAILS=1`. `plugin.version` comes from the plugin manifest and needs two conditions: the name is not redacted, and the manifest declares a version.

```bash
export OTEL_LOG_TOOL_DETAILS=1
```